**Q: What is each of the three segments supposed to accomplish in a QuickDesign editorial commercial?**

The QuickDesign skill assigns one beat to each. Segment 1 is the Open: the subject does something specific that hooks attention, with a posture, gaze or action that establishes the world. Segment 2 is the Reveal, the punchline beat, where the visual changes meaningfully through a movement, a turn, a prop shift or something new in frame. The skill insists that this segment must earn its existence with a beat change. Segment 3 is the Close, the resolution or payoff. It brings the open back, lands the call to action and leaves the viewer with the brand mark.